The Anthropic SDK for C# (GitHub repository anthropics/anthropic-sdk-csharp) is mostly generated code, meaning that a code generator produces most of it. Its CONTRIBUTING.md explains what this means for manual edits: modifications "will be persisted between generations", so they survive when the generator runs again. The file adds a warning that such modifications may result in merge conflicts between the manual patches and the changes coming from the generator.